Opening the folder from the original deployment is the first move of an engineer at a crane rental firm, who has been asked to run the link between Claude and the fleet tools from a second Kubernetes cluster. The first cluster will stay in service.

This is another install of an existing Claude Enterprise MCP tunnel, and the folder should be left alone. Whenever an existing install is kept, the new Helm `values.yaml` is written in a new directory, so the earlier install keeps its files.

Three things in the new file match the first install: the tunnel ID (`tunnel.id`), the domain (`tunnel.domain`), and the routes to the MCP servers (`gateway.config.routes`). The engineer also adds `gateway.replicaCount`, which defaults to 2, with a value that keeps all installs together at three tunnel clients at most.